Sending a fax through Zoom Phone, uploading a fax file, reading a user's SMS sessions or one session's details, and syncing SMS by session ID are each handled by a Zoom Phone API. So are listing and updating the opt statuses of numbers assigned to an SMS campaign, and getting the usage reports for fax charges and for SMS/MMS charges. In the classic OAuth scopes reference of the partner-built Zoom plugin for Claude, these APIs all appear under the sub account scope `phone:master`.